A clinic-scheduling startup's founder, Tomás, has a working mockup of a new booking screen. He wants his co-founder to change it, his support lead to leave remarks, and a sales colleague only to look. So far he has been pasting screenshots into three separate chats.

The Share control in Claude Design covers all three people. A design is saved under Artifacts, and nobody else can open it until Tomás shares it. With Share, he chooses who can open the design and gives each person one of three levels of access: view, comment or edit. Everyone he invites needs a Claude account, so he should confirm that the sales colleague has one. On Team and Enterprise plans, an owner of the organization decides whether a design can be shared outside it. The Help Center's Share artifacts article lists the options on each plan.